While browsing the Claude marketplace, Tendai, an engineer who is paid in one currency and supports family in another, comes across a finance connector from a company he has never heard of. He wants to know who is behind it and whom the product is meant for.

The listing for PocketSmith Complete Access answers in the company's own words. PocketSmith calls itself "a leading personal finance software, trusted by over 380,000 users in 190 countries." It says it helps "Household CFOs" around the world take control of their money and achieve their financial goals.

PocketSmith also names what it offers: forecasting, multi-currency support and flexible budgeting tools, which it describes as a highly customizable approach to money management. Multi-currency support is the item that matches Tendai's case. These figures and descriptions are PocketSmith's own claims about itself.